Baseline multipliers appear in three columns of the `/claude-api hillclimb` status table for a Claude-powered app: out toks, tool calls and `$/run`. Every round after the baseline shows its value with a ratio to round 0, and notable shifts carry an up or down marker. In an illustrative table, not a measurement of any particular model, a round that set `effort=medium` moved test from 0.62 to 0.68, cut s/turn from 19.8 to 11.2, and showed `$/run` as $1.40 (0.5×) marked down against a $2.60 baseline.